Ask one question before wiring tools into a Claude application: can every tool simply execute the moment Claude calls it? If yes, the agentic loop can be delegated to the SDK, and the beta feature that does this is the tool runner. If the answer is no, because a human has to sign off on calls, because the team wants its own logging, or because execution depends on conditions, write the loop by hand. That hand-written approach is called the manual loop.